**Q: What lifecycle states can a cloud session be in, and does any of them explain a 404 on a brand-new one?**

A remote session in the Claude Compliance API has a `status` of `pending`, `active`, `paused`, `archived`, or `failed`. There is no deleted state, because deleted sessions are never returned.

`pending` is the one that fits your case. It means the session is being provisioned and has no transcript yet, so `GET /v1/compliance/apps/sessions/remote/{session_id}/messages` returns 404 until provisioning completes. Check `status` in the list response and fetch that session's messages later.

New statuses may ship, so pass through any value you don't recognize. These endpoints are available only to Claude Enterprise organizations.